Questions about the Zoom Meeting SDK on Android have one stable place to link to inside the Zoom plugin for Claude, and that place forwards the reader to `../android/SKILL.md` as the first stop. The file that plays this role is `skills/meeting-sdk/references/android.md`. It can be found in the GitHub repository anthropics/knowledge-work-plugins, within the `partner-built/zoom-plugin` directory that holds the plugin.